Admins who look after Claude Desktop on a third-party cloud gained a web-based way to manage the app on September 8, 2026. On that date Anthropic announced a beta release aimed at IT departments and administrators, and it described use of the new tool as optional. The tool is called the Enterprise Admin Console.